**Q: My Claude Code status line scripts aren't Bash. How do I write the clickable link string in Python or Node?**

The link uses OSC 8 escape codes in every language: an opener carrying the URL, the visible text, and an empty closer. Only the way you spell the escape characters changes. Python uses `\033` and `\a`:

```python
link = f"\033]8;;{remote}\a{repo_name}\033]8;;\a"
print(f"[{model}] 🔗 {link}")
```

Node.js uses `\x1b` and `\x07` inside a template literal:

```javascript
const link = `\x1b]8;;${remote}\x07${repoName}\x1b]8;;\x07`;
console.log(`[${model}] 🔗 ${link}`);
```

In both, `remote` is the HTTPS URL of your GitHub repository, the name variable is the label, and `model` is `model.display_name` from the session JSON on stdin. Claude Code displays the printed line, and Cmd+click (macOS) or Ctrl+click (Windows/Linux) opens it.